**The `pending` status of a remote session**

`pending` is one value of `status` on a Compliance API remote session, a Cowork session that runs in an Anthropic-managed cloud environment. It marks a brief transient state that resolves before any transcript content exists. The two endpoints handle it differently: List remote sessions (`GET /v1/compliance/apps/sessions/remote`) includes `pending` sessions in its results, while the messages endpoint, which serves transcripts, returns 404 for them.